Take a conversation with 100,000 cached tokens that one Claude model refuses and a second model answers on retry. If the retry sent the refusal's token and it was accepted, the response counts those tokens as reads and shows 0 cache writes:

```json
{
  "usage": {
    "input_tokens": 32,
    "cache_creation_input_tokens": 0,
    "cache_read_input_tokens": 100000,
    "output_tokens": 264,
    "fallback_credit": { "status": { "type": "redeemed" } }
  }
}
```

The last line names the reason: fallback credit, in beta on the Messages API, was redeemed on this retry.